Priya is a developer who gets solid AI help with a popular programming language. When she moved to an obscure one that few people write about, the answers kept their confident tone but became less dependable. She now wants a way to tell in advance which questions are safe.

The Knowledge section of the Claude Academy course "AI capabilities and limitations" addresses this. A model knows what appeared in its training data frequently, recently and consistently. It is therefore strong on mainstream topics and popular languages, and weaker on anything rare, recent, niche or contested. In two lessons, learners practice judging where a question sits on that spectrum. For Priya, a question near the mainstream end is one whose answer she can trust, while a question at the niche end is a signal to bring her own sources.